**Suppose our company racks up 2,000 hours of code execution in a month. What do we owe for it?**

For the code execution time, $22.50 USD. Every organization on the Claude API receives 1,550 free hours of code execution usage per month, and hours past that are billed at $0.05 USD per hour, per container. In your case 2,000 − 1,550 leaves 450 billable container-hours, and 450 × $0.05 is $22.50.

The free hours belong to the organization as a whole. Token costs are separate and come on top. This time-based billing applies to requests without `web_search_20260209` or `web_fetch_20260209` (or later versions); with one of those tools included, code execution adds no charge.